"Working at the frontier: Why Base44 trusts Claude Fable 5 with their most challenging engineering work" is an Anthropic customer story dated July 15, 2026. It featured Yoav Orlev, Head of Product at the vibe-coding platform Base44. Orlev joined the company as its first employee and, at the time of the story, had seen his team build on every Claude model since Sonnet 4.